**Q: We're scoping a React Native app on the Zoom Video SDK, and a teammate told me the helpers go beyond audio and video into things like chat, recording and live transcription. Is that so?**

Your teammate is right, going by the React Native module map in the partner-built Zoom plugin for Claude, found in Anthropic's knowledge-work-plugins repository. That reference file lists five groups of helpers for the Zoom Video SDK for React Native. Session/user helpers come first, followed by audio/video/share helpers. A third group pairs chat with the command channel, and a fourth covers recording, live stream and live transcription. The last group collects phone, CRC, annotation and subsession helpers. Helpers form one of three areas in the map, next to the core wrapper and the types and enums.